**Q: I'm writing a client for `claude mcp serve`, and a Bash result came back with `backgroundOutputPath` in it. I never asked for a background run. Why is it there?**

That field tells you the call left its command running in the background, and its value is the path of the command's output file. You'll find it in the JSON text of a Bash or PowerShell result.

Two situations produce it. One is your client setting `run_in_background: true` on the call. The other probably explains your case: a foreground command can move to the background when it reaches its timeout. Your client should therefore check for the field even on calls it meant to run in the foreground.

`backgroundOutputPath` requires Claude Code v2.1.295 or later.